**Q: One of my Amazon products is sitting there and customers can't purchase it. I have no idea why. Is there anything in Claude that can tell me what's wrong?**

Look at `listing-buyability`, a skill in the Amazon Selling Partner plugin, which connects your Amazon Seller Central account to Claude and is currently in beta. The plugin's marketplace listing says that this skill diagnoses why a seller's listing isn't buyable, then relays the specific reason along with the next step to take. To reach that diagnosis, it checks the three things that make a listing buyable. Among them are a complete product and a valid purchasable offer.